**Q: I'm new to banking decks and poking around Anthropic's Pitch Agent plugin. Does its pitch-deck skill say anywhere what data belongs on, say, a competitor slide or a market size slide?**

It does, in a reference file named `reference/slide-templates.md`. The pitch-deck skill in the anthropics/financial-services repository points there for detailed data requirements, formatting principles and example column headers for each slide type. Five common types are covered:

- Market Definition
- Market Sizing/TAM
- Competitive Landscape
- Financial Summary
- Transaction Comparables

Your two examples correspond to Competitive Landscape and Market Sizing/TAM. The file is one of four references that the skill says to read at the start of a task, before beginning any work.